**How to order the steps of a screening with KYC Screener**

The Claude marketplace lists a plugin called KYC Screener (claude.com/marketplace/plugins/kyc-screener) that parses onboarding documents, runs the rules engine and flags gaps. KYC means know your customer, and AML means anti-money laundering. Two of the plugin's skills are meant to be used in a set order.

**Step 1: parse the packet with kyc-doc-parse.** This skill is intended as the first step of KYC screening. It takes an investor or client onboarding packet and turns it into structured KYC fields:

- identity
- ownership
- control
- source of funds
- document inventory

**Step 2: apply the rules with kyc-rules.** The listing says to use this skill after kyc-doc-parse, and it works on a parsed onboarding record. It applies the firm's KYC/AML rules grid to that record and does three things. It assigns a risk rating, it lists every rule outcome with the rule cited, and it flags what is missing or escalation-worthy.

**Where sanctions and PEP screening appears.** Screening against sanctions lists and PEP (politically exposed person) lists is part of the description of the plugin's kyc-screener component. That component also parses an onboarding document packet, runs the firm's KYC/AML rules engine and flags gaps for escalation. It is meant for new-client onboarding or for a periodic refresh.